A quality engineer reviewing an estimate spots a slot with no tolerance on the customer's drawing. She checks whether Claude filled in a typical value.

Claude for Manufacturing's rfq-to-quote skill forbids that on every geometry path, meaning every way its design step can obtain a model. Tolerances are read, never inferred. If a general note on the drawing covers the slot, Claude may apply that tolerance and must cite the note, which counts as reading. If the drawing gives no tolerance and no note covers the feature, nothing is invented and the feature goes on the `unreadables` list, where she should look for it.

Two more rules apply on all paths. Each one passes an integrity check before and after its CAD step, and each one stops at Gate 3, where an estimator turns the draft into something hours can be derived from.